**Why an Enterprise user still sees the classic side panel**

An Enterprise plan member may open Claude's side panel in Chrome and find the classic experience instead of the Claude Cowork interface. That is what the panel shows before the organization has switched on both Cowork in the cloud and Claude in Chrome. Enabling them falls to an owner or admin, so the member's next step is to contact their admin. Both settings are requirements for the Cowork side panel of Claude in Chrome on Enterprise plans.